**How closely to check an automated file cleanup**

A tax form or a contract warrants more careful inspection after a cleanup than a batch of screenshots, which you can simply skim. Either way, do a quick check before you treat the work as finished. Open one or two files in the new folders and see whether they are where you'd expect to find them, and verify that everything removed really was junk. When Claude organizes files through Claude Desktop, you confirm the removals against the "Cleaned up" list in its summary.